A licensed use, a fair use, material that is not actually infringing, and a takedown sender who doesn't own the work are all reasons a subscriber might believe content was wrongly removed under the DMCA. Each can ground a good-faith belief that the removal resulted from mistake or misidentification. The takedown skill of the ip-legal plugin, in Anthropic's claude-for-legal repository, identifies that good-faith belief as the statutory test for a counter-notice under §512(g)(3).